**Q: I've approved my columns and I'm in a hurry. Why does tabular-review want to look at only a handful of contracts before doing the whole pile?**

That is the sample run, Step 2 of the tabular-review skill in the corporate-legal plugin of Anthropic's claude-for-legal repository. The skill says, "Do not fan out to 200 documents on an untested schema." Fanning out means running one sub-agent per document across the full set, and the schema is the typed list of columns. Claude is told to run 3–5 documents first and show you the resulting rows. It then adjusts the schema, re-runs the sample and confirms with you. The stated reason is that this saves you from a full run that has to be thrown out.